**Q: I looked under Discover in Claude's connectors and Claude Academy isn't listed. Am I stuck waiting?**

No. If the Claude Academy connector is not in the directory yet, add it yourself as a custom connector in Claude on the web or desktop. Name it "Claude Academy" and give it this URL:

```
https://academy.claude.com/mcp
```

That address is the connector's Model Context Protocol (MCP) server, which needs no account or sign-in. Then open the tools menu in a chat and confirm that Claude Academy is enabled. On Team and Enterprise plans, an organization owner or admin may need to enable the connector for the organization first.